**Q: I hand-edited the plan Claude wrote in the synthetic test data notebook. Rerunning the parsing cell will wipe out my edits, right? Should I back them up every time?**

The parsing cell won't replace them. In the Claude Cookbook recipe "Generate synthetic test data for your prompt template," the Python code stores a plan from the response only under a two-part condition:

```python
planning_match = re.search(r"<planning>(.*?)</planning>", result, re.DOTALL)
if planning_match and not planning_text:
    planning_text = "<planning>\n" + planning_match.group(1).strip() + "\n</planning>"
```

`planning_text` is the variable holding Claude's plan for generating test values. A new plan is saved only if the response contains a `<planning>` block and `planning_text` is empty. Once the variable holds text, whether Claude's original or your edited version, the assignment is skipped. The same plan therefore carries through later test case generations, and `get_test_data` tells Claude to follow it instead of writing a new one.